**When removing the edit is not enough to keep a change**

A code change can succeed at its direct goal and still be backed out. Consider a harness for Claude Sonnet 5.5, a Claude API model with preserved thinking, where a fix stops one rewrite of earlier history and the matching line disappears from the `prefix_diff.py` output. If the quality eval then gives a different result, the outcome is recorded and the fix is reverted, with an exception for changes made for safety. So the eval can overrule that cleared line, which is known as the attribution line.